**Our agent's skills just showed up in the cloud container and I never thought about it. What happens to them once we host the sandbox ourselves?**

The download becomes a job for the SDK code on your side. Claude Managed Agents fetches skills automatically in `cloud` environments, where Anthropic runs the container. In a `self_hosted` environment, where tools execute on your infrastructure, either `EnvironmentWorker` (the SDK helper that polls for work and runs tools) or `AgentToolContext` fetches them. The skills land in `{workdir}/skills/`, under the working directory. That fetch has two prerequisites: a `client` and a `session_id`. If skills are missing from the directory, check that both were available.